**`summarize_long_document()` and its names in other languages**

`summarize_long_document()` is the Python name of the function in Anthropic's legal summarization example that splits a document into chunks, has Claude summarize each one, and creates a final summary from the results. The versions for other languages spell it differently:

| Language | Function name |
| --- | --- |
| Python | `summarize_long_document()` |
| TypeScript, Go, Java | `summarizeLongDocument()` |
| PHP | `$summarizeLongDocument()` |
| C# | `SummarizeLongDocument()` |